Prophecy DataGPT's listing in the Claude marketplace suggests two prompts to try. The first is "Reconcile this month's invoice export against payments in Snowflake and flag mismatches." The second follows on from it, changing the matching rule and asking for a rerun: "Count anything within $1 as a match, rerun, and share the unmatched list with my AP manager."